**Where an admin sign-in leaves state, and what clears each part**

To call the Claude Admin API with an access token, an administrator uses the latest `ant` CLI to sign in with the `org:admin` scope:

```bash
ant profile list
unset ANTHROPIC_API_KEY
ant auth login --profile admin --admin
export ANTHROPIC_AUTH_TOKEN=$(ant auth print-credentials \
  --profile admin --access-token)
```

`--admin` adds `org:admin` to the normally requested scopes, and `--profile admin` keeps the result in a separate profile. The sign-in reaches the whole organization and not just one workspace, so the commands belong in a shell set aside for administration. They leave three kinds of state behind.

**Environment variables, local to one shell.** The second and fourth commands change variables only where they ran. Closing that shell discards the changes. To go on using it, unset `ANTHROPIC_AUTH_TOKEN` and put `ANTHROPIC_API_KEY` back if it is something you use.

**The active profile, shared by your shells.** The login makes `admin` active everywhere, which lets clients in other shells that follow the active profile run with admin rights. The first command exists for this reason: its asterisk shows which profile to return to. When that profile is `default`, the way back is `ant profile activate default`.

**The stored credential and its tokens.** Returning to the earlier profile leaves the `admin` credential on disk. `ant auth logout --profile admin` revokes that profile's tokens on the server and deletes the credential, which suits the case where the next session won't reuse it.

Someone with no profile besides `admin` runs `ant auth logout --all` so that `admin` doesn't remain active. That command revokes tokens on the server and removes all profiles and credentials.